`embed()` is the call for Voyage AI by MongoDB's text embedding models, shown here with the `voyageai` Python package:

```python
import voyageai

vo = voyageai.Client()
result = vo.embed(["Sample text 1"], model="voyage-4", input_type="document")
```

Other model families have their own methods. `multimodal_embed()` serves `voyage-multimodal-3.5` and `voyage-multimodal-3`, `contextualized_embed()` serves the contextualized chunk models `voyage-context-4` and `voyage-context-3`, and `rerank()` serves the rerankers, which rank documents by relevance to a query. Voyage AI is an embeddings provider that developers can use alongside Claude.